TestChimp MCP is a listing in the Claude marketplace, found at claude.com/marketplace/plugins/testchimp-mcp. The listing describes TestChimp as a "QA platform for coding agents", where QA means quality assurance. It names four activities that a user carries out from Claude: planning tests, writing tests, running tests and maintaining tests. The page has an "Add to Claude" link and lists the tools that TestChimp MCP provides.